**Acceptance criteria for an automated Claude cost-search harness**

This harness runs an eval repeatedly to find a cheaper configuration of a Claude-powered app at equal or better quality. The incumbent is the best configuration so far. The noise band is the eval's run-to-run variation. The joint confirm is the final gated check of the combined configuration.

1. **Given** a prompt variant that scores better than the incumbent by less than the noise band, **then** the harness records a miss and keeps the incumbent.
2. **Given** two misses in succession, **then** no further prompt variants are generated for that model.
3. **Given** a candidate with lower effort, **then** the verdict comes from aggregate non-inferiority across multiple runs: overall quality must be no worse than the incumbent's. On representative benchmark evals, failures at reduced effort moved between runs, landing wherever the margin was thin.
4. **Given** one named eval case that passes or fails at the lower effort, **then** that result alone neither approves nor blocks the cut. The harness has no per-case veto for effort decisions, because the set of failing cases differs from run to run.
5. **Given** a joint confirm that passes its gates, **then** the configuration is marked ready to ship.
6. **Given** a joint confirm that fails, **then** the harness ends the search and produces an honest report of the best configuration that passed its gates.
7. **Given** the results of a failed confirm, **then** they are never fed back into candidate selection. A new search on confirm data is treated as a defect in the harness.

Criteria 3 and 4 rest on benchmark measurements, so the behavior should be re-measured on the app's own eval.